Someone who wants to make a new mind map, find one they already have, or revise its contents while working in Claude can look to the Claude marketplace for a plugin that covers those three jobs. That plugin is MindMeister, whose marketplace entry offers an "Add to Claude" button and describes it as a way to build, search and edit mind maps inside Claude.